`allowClaudeInChromeWithManagedMcp`, the Claude Code key that lets the built-in Claude in Chrome server run alongside a deployed `managed-mcp.json`, has Managed scope with an extra restriction. Claude Code reads it only from the device's own managed settings, which means one of three places: a plist deployed through MDM, an HKLM registry key, or a system `managed-settings.json` file. The key needs Claude Code v2.1.282 or later.